A value of `"500000"` in the Spend Limits API is a decimal string counted in minor units, so in cents it means $5,000. To apply that figure as one member's monthly limit in a Claude Enterprise organization, pair it with a user scope and the `monthly` period. The result is a per-user override, and the response reports its `id` and `amount`. In the Python SDK's beta namespace, the method that does this is `spend_limits.set`, and the Enterprise Admin API key behind the call must hold `write:spend_limits`.

```python
client = anthropic.Anthropic()

override = client.beta.organization.spend_limits.set(
    scope={"type": "user", "user_id": "user_01AbCdEfGh"},
    amount="500000",
    period="monthly",
)

print(override.id, override.amount)
```